**`dpkg --verify claude-desktop` and the repair steps**

`dpkg --verify claude-desktop` lists the damaged files in the offline Linux package of Claude Desktop on third-party (3P). After running it in a terminal, reinstall the package and restart the app. The `.deb` that you reinstall from must be the version that's installed.

```bash
dpkg --verify claude-desktop
sudo apt install --reinstall ./claude-desktop-offline.deb
```

On a device that gets the package from your own apt repository, replace the second command with `sudo apt-get install --reinstall claude-desktop`.